**Q: I'm pretty new to crypto and mostly want current prices plus a view of the whole market. Can the CoinMarketCap plugin for Claude handle both?**

It covers both. CoinMarketCap MCP, the integration listed as the CoinMarketCap plugin in the Claude marketplace, gives access to real-time cryptocurrency price quotes. For the wider market, it offers global market metrics, and its listing names the Fear and Greed Index as one of them. BTC/ETH dominance data is available as well. The plugin's tool list includes `get_crypto_quotes_latest` and `get_global_metrics_latest`, whose names line up with price quotes and global metrics.